Rafael provides liquidity on Uniswap for a trading desk. His TRES Finance balances include a row called `UNI-V3-POS`, yet the row is absent from the regular token table of his validation report, and he wonders whether something was lost.

The removal is part of the design. The tres-asset-balance-validation skill in the TRES Finance plugin for Claude Code, which checks TRES balances against DeBank, removes position NFT tokens from the regular comparison. These are tokens that stand for a DeFi position. The skill's examples are `UNI-V3-POS`, `RCL`, `SAB-LOCKUP`, `SLP`, `STEER` and `UNI-V4-POS`.

They are removed because the underlying token rows from DeFi positions replace them. The skill compares the tokens inside the position between TRES and DeBank instead of the NFT row. Rafael should look in his wallet's DeFi Positions section of the HTML report, where those underlying tokens appear.